A graduate student has gene expression counts and chromatin accessibility peaks measured from the same cells, and she wants a single call that takes her from raw matrices to clusters. The MultiVI reference of the scvi-tools skill, part of the bio-research plugin in anthropics/knowledge-work-plugins, offers `analyze_multiome` for this. MultiVI is a deep generative model that learns a joint latent representation across RNA-seq and ATAC-seq data. The function takes RNA count data and ATAC peak data as two AnnData objects:

```python
def analyze_multiome(
    adata_rna,
    adata_atac,
    batch_key=None,
    n_top_genes=4000,
    n_top_peaks=50000,
    n_latent=20,
    max_epochs=300
):
```

The defaults are 4,000 highly variable genes, 50,000 peaks, 20 latent dimensions and at most 300 training epochs, and the batch column is optional. The function ends with `return mdata, model`, so she receives the MuData object holding the joint representation along with the trained model.